`/code-review ultra develop` runs Claude Code's ultrareview, the deeper cloud review, with `develop` as the base branch. By default, ultrareview compares your current branch against the repository's default branch. A branch name typed after `ultra` replaces that base.

```text
/code-review ultra develop
```

With `ultra`, Claude Code reads a single word as a base branch or a PR number. Longer text that names neither becomes a note attached to the review.